**Restricting a tool call that comes from Claude's JavaScript**

To block a call made from code in Claude Code's experimental Code Mode, or to require approval for it, target the tool by its ordinary name. A shell command is still `Bash`, and an MCP tool keeps its own name, whether you use a `deny` rule, an `ask` rule or a `PreToolUse` hook. A denied shell command can still get through when it's written in a form the Bash rule's text match misses, in Code Mode and outside it alike. When a limit must hold however the command is written, look to sandboxing.